**Our skill has a bunch of folders with scripts and reference files. How can an agent browse what's inside when it's served from an MCP server?**

The method for this is `resources/directory/read`, defined in the Model Context Protocol (MCP) Skills Extension, SEP-2640 (created 2026-04-23). Given a directory resource, it lists that directory's direct children, which lets an agent navigate a skill's supporting files in a scoped way, one level at a time. Keep in mind that the method is optional. A server declaring the extension always implements `skills/list` and `skills/get`, but it need not offer `resources/directory/read`, so a client can't count on it everywhere. SEP-2640 captures the design as accepted, and later changes appear in the current MCP specification and changelog.